**I remember `CLAUDE_CODE_SYNTAX_HIGHLIGHT` only affecting diffs. How do I also get rid of the coloring in code blocks?**

What you remember was true of older releases. Before v2.1.339, Claude Code applied this environment variable to diffs and nothing else. From v2.1.339 on, the same switch has a wider reach: the value `false` turns syntax highlighting off in three places, namely diffs, code blocks, and file previews. No second variable is needed.

```bash
export CLAUDE_CODE_SYNTAX_HIGHLIGHT=false
claude
```

If code blocks and file previews are still highlighted after you set it, check which Claude Code version you are running, since a release earlier than v2.1.339 only removes highlighting from diffs.